The Managed Agents API supports dynamic workflows, the beta feature of Claude Managed Agents that lets an agent write a multi-agent program (a workflow) and start executions of it (workflow runs). Model coverage for this support is listed as "All models." That listing is shared by the Claude API, Claude Platform on AWS, and Claude Models on Google Cloud (Anthropic managed), with beta status on each platform.